Code in a chess-coaching app calls `client.messages().create(params)` and gets back a parsed `Message`. The developer wants the identifier that the Claude API attaches to each HTTP response, and is about to place a logging proxy in front of the Java service just to see it.

No proxy is needed, because the Anthropic Java SDK offers raw responses. Placing `withRawResponse()` between `messages()` and `create(params)` changes the return type to `HttpResponseFor<Message>`, a class in the `com.anthropic.core.http` package:

```java
import com.anthropic.core.http.HttpResponseFor;
import com.anthropic.models.messages.Message;
import java.util.Optional;

HttpResponseFor<Message> message = client.messages().withRawResponse().create(params);

Optional<String> requestId = message.requestId();
```

The `requestId()` method reads the `request-id` response header. Its return type is `Optional<String>`, not a plain `String`, so the coaching app handles it as an `Optional` before writing it to a log.